**`BadRequestError` from sending a tool result killed my whole worker**

*The tool ran fine and my payload looks right. Python SDK, Claude Managed Agents (beta) with dynamic workflows.*

A 400 here can be the server refusing your answer, which can happen when the answer comes after the server archived the thread that made the call. It archives a workflow run's threads itself, and a call still waiting on you at that point is void. Catch the error, log it and carry on:

```python
try:
    client.beta.sessions.events.send(
        session.id,
        events=[{
            "type": "user.custom_tool_result",
            "custom_tool_use_id": event.id,
            "content": [{"type": "text", "text": result}],
        }],
    )
except anthropic.BadRequestError as error:
    print(f"Answer to {event.name} refused: {error.message}")
```

Your loop should still exit only at an `end_turn` idle with no run open, or on `session.status_terminated`.